**I'm planning to point the knowledge-wiki quickstart at my own folder of documents, and I'm a bit nervous about a surprise bill. Am I right that it warns me before it spends anything?**

Yes. For your own folder, or for any document tier other than `core`, the notebook prints an estimate at list price before it starts building the wiki, and it stops if that estimate is above your budget. Only the `core` tier (8 filings, about $16 at list price) was actually recorded, so there is no measured cost for the other tiers or for a custom corpus. In the knowledge-wiki quickstart from `anthropics/claude-quickstarts`, you select your own corpus by setting `COOKBOOK_DOCS` to a folder of provenance-stamped `.txt` files.